A connection to `mcp.buildwithorbit.ai` and a way to search for APIs come together in a single Claude marketplace plugin. The connection is handled by a component called Orbit, while API discovery through Orbit's agent-friendly search belongs to a component called `discover`. Both parts are included in the plugin named Orbit by Postman API and MCP Server.